**How to work through a `/tabular-review` spreadsheet as the reviewer**

These steps apply to the Excel or Google Sheets file produced by the `/tabular-review` skill in the corporate-legal plugin (GitHub repository anthropics/claude-for-legal), where rows are documents and columns are data points.

1. **Start with the `_schema` sheet.** It holds the column definitions, which makes the file self-documenting.

2. **Read the colors.** They show each cell's state. White is answered. Yellow is `unclear` (something is there but can't be confidently classified) or `needs_review` (a human must make the call). Gray is `not_present` (the document was read and the clause isn't there).

3. **Hover to see the evidence.** A cell comment in Excel, or a note in Sheets, displays the supporting quote. The quote and its location also sit in a hidden source column paired with each data column.

4. **Don't look for a score.** The skill produces no confidence scores, taking the view that a figure like 0.73 is not information. The `unclear` and `needs_review` states and the verbatim quotes are the signal. If a quote doesn't support its value, flag it.

5. **Look for unread documents.** The skill does not silently skip anything: every document the user pointed at has a row, and one that couldn't be read appears as a row of `needs_review` with a note.

6. **Open the documents.** The skill states that it does not replace reading them; it tells you where to look. It also does not pass off a paraphrase as a quote.

7. **Mark what you checked.** Each data column has a `Verified` column, blank by default and filled in by the reviewer. It lets the deal team see at a glance what a human has actually checked.